**A required plugin's local server starts although local servers are off**

Ines set `isLocalDevMcpEnabled` to `false` in her organization's managed Claude Desktop configuration. She also installs a build-tools plugin for all users, and it includes a local MCP server. After an update, a developer reports that this server is running in a Code session, and Ines suspects a fault.

The behavior was a deliberate change. From Claude Desktop v20.24353.0 (2027-01-05), with `isLocalDevMcpEnabled` at `false`, local MCP servers of plugins that an administrator requires or installs for all users started in Code sessions. The exception is when `allowedPluginMcpServers` is set. Ines hasn't set that key, which explains what the developer saw.

The release changed one more effect of the key: in organizations with the Enterprise Admin Console, `false` no longer stopped Claude in Chrome. Ines should not rely on it for that purpose.